An engineer at a game studio is setting up build-triage agents on self-hosted Claude Managed Agents on Kubernetes. While filling in `cma-values.yaml`, she reaches a field that wants the address of the cluster's API endpoint, and she doesn't know where to find it.

The field is `egress.gateway.apiServerCIDRs`, one of the settings for the egress gateway, the proxy that sits between sandboxes and the internet. One command prints both the addresses and the port of the endpoint:

```bash
kubectl get endpoints kubernetes -n default
```

The addresses go into `apiServerCIDRs`, in a form such as `203.0.113.10/32`. When the printed port is something other than 443, she also sets `egress.gateway.apiServerPort`. Clusters where Amazon VPC CNI enforces network policy are the exception: there, `apiServerPort` stays at `443`, and the `kubernetes` Service's `CLUSTER-IP` joins the list as a `/32`.